**In C#, I'm filling the `PredefinedAgents` lists for a multiagent Managed Agents setup. Is there a rule about their inference geo settings?**

There is: they must agree. In Claude Managed Agents (beta), the `multiagent` configuration lets an agent hand work to other agents, and its `subagents` and `workflows` settings each have a `predefined_agents` list (`PredefinedAgents` in C# and Go, `predefinedAgents` in Java and PHP). The agent itself and every agent in both lists must all pin the same inference geo, or all have no pin. Everyone on `"us"`, everyone on `"global"`, or nobody pinned satisfies the rule. Mixing the two values doesn't, and neither does mixing pinned agents with unpinned ones.